**Q: Before I run the reg-gap-analysis skill from the AI Governance plugin in claude-for-legal, can you tell me what the fix-it plan at the end looks like?**

Step 5 produces a remediation plan. It opens with a work-product header that differs by the user's role, then gives the effective date, the date enforcement begins if that is different, and whether the regulation applies to the company as Builder, Deployer or Both. Four sections follow: "Must-do before enforcement," "Should-do" (important but not blocking enforcement), "Already compliant" and "Accepted gaps." The first two use the same table:

```markdown
| Gap | Fix | Owner | Due | Status |
|---|---|---|---|---|
| [gap] | [specific fix] | [name] | [date] | [ ] |
```